The Status Reporting Protocol in the research step of Anthropic's Clinical Trial Protocol skill (repository anthropics/healthcare) instructs Claude to always inform the user when it performs a regulatory research action. Each of five situations has a fixed line format, listed here in the order database query, document review, regulation lookup, results found and no results:

```
🔍 Searching [DATABASE] for [terms]...
📄 Reviewing [TYPE]: [name/number]...
📋 Checking [CFR REF] for [purpose]...
✓ Found [N] results: [summary]
⚠️ No direct matches. Expanding search to [alternative]...
```